Hours into a data-cleaning session, an application may need to give Claude new formatting instructions and still keep its prompt cache hits. On Claude Opus 4.8, starting May 28, 2026, it could do so by adding an entry with `role: "system"` to the `messages` array after a user turn. Placement rules limited where the entry could go, and the request needed no beta header. Anthropic named this capability mid-conversation system messages.